Procurement at a shipping agency has not yet chosen a cloud, but the engineering team must start now on a helper that keys vessel manifests into a desktop port program. They need a model that will survive whichever decision arrives.

Six models have the computer use tool, Claude's screenshot, mouse and keyboard control, available without beta status on every platform that lists it: Claude Opus 5.5, Claude Opus 5, Claude Opus 4.8, Claude Sonnet 5.5, Claude Sonnet 5 and Claude Haiku 5.5. Those platforms are the Claude API, Claude Models on Google Cloud (Anthropic managed and Google managed), Microsoft Foundry (hosted on Anthropic and hosted on Azure), Amazon Bedrock, Amazon Bedrock (bedrock-runtime) and Claude Platform on AWS.

Building on any of the six through the Messages API keeps every option open. Claude Opus 5.6, by contrast, is missing from Amazon Bedrock and from Microsoft Foundry (hosted on Azure).